**Current ways to set thinking and a stderr callback in Python**

New Python Agent SDK code configures thinking through the `thinking` field of `ClaudeAgentOptions`; the integer option that it supersedes, now deprecated, is `max_thinking_tokens`. A function of type `Callable[[str], None]` can be registered under `stderr`, which is `None` by default. Do not confuse it with the similarly named `debug_stderr`, a different field that defaults to `sys.stderr` and is marked deprecated.

```python
def on_stderr(text: str) -> None:
    print(text)


options = ClaudeAgentOptions(stderr=on_stderr)
```